Proposed code changes pile up on a senior developer's desk, each touching several files, and he wonders what an automated reviewer would look at and where its remarks would appear. Bito's AI Code Review Agent is built for this job. As Anthropic's case study on Bito describes it, the agent uses Claude's extensive context window to analyze three things within a pull request: the diffs (the changed lines), the relationships between files, and architectural patterns. It then gives semantic feedback on code quality, identifies anti-patterns, and flags potential security flaws. The suggestions arrive as comments within the pull request and the engineering team's Git workflows. The developer would therefore read the agent's feedback in the pull request itself, alongside the change under review.